# How to cut a large feature down to size with write-spec

The write-spec skill, from the product-management plugin in Anthropic's knowledge-work-plugins repository, helps Claude turn a feature idea into a product requirements document (PRD). The steps below apply its guidance to a request that is too big.

1. **Split oversized stories.** "As a user, I want to manage my team" is the skill's example of a story that is too large; break it into specific capabilities.
2. **Fix the other common faults.** Rewrite stories that are too vague, that prescribe a solution such as a dropdown menu when they should describe the need, or that state no benefit. Remove internally focused items such as a database refactor, because those are tasks.
3. **Test each remaining story.** A good one can be developed and delivered on its own (Independent), leaves details open to discussion (Negotiable), delivers value to the user (Valuable), allows a rough effort estimate (Estimable), fits in one sprint or iteration (Small) and can clearly be verified (Testable).
4. **Rank the requirements with MoSCoW.** Under this framework, a Must have is non-negotiable because the feature is not viable without it. A Should have is important but not critical for launch, a high-priority fast follow. A Could have is desirable if time permits, and cutting it will not delay delivery. A Won't have (this time) is explicitly out of scope, though it may be revisited in future versions.
5. **Record the schedule.** The PRD's Timeline Considerations section lists hard deadlines (contractual commitments, events, compliance dates) and dependencies on other teams' work or releases. If the feature is still too large for one release, this section also carries the suggested phasing.